The address api.agentsverify.dev is the endpoint reached by a connector called Agentsverify. In the Claude marketplace on claude.com, this connector is the only item shown as included in an email list verification plugin. That plugin is AgentsVerify, whose name differs from the connector's only in the capital "V".